**Q: Wordsmith: is Claude in the product, or just used by their developers?**

Both, according to Anthropic's *The Founder's Playbook: Building an AI-Native Startup*. Wordsmith was founded by a lawyer-turned-CTO to provide reliable AI-powered legal technology for in-house legal teams. Inside the product, Claude is the reasoning engine for three capabilities: contract review, agreement drafting and document review. On the development side, Wordsmith's engineering team uses Claude Code, Anthropic's coding agent, for building and evolving the platform itself.